Two things puzzle the librarians of a city library system after a scripted rollback of their cataloging plugin. Edits saved in claude.ai no longer reach staff, and a build that was waiting on its content scan never went live.

Both follow from a successful served-version change, `POST /v1/organizations/plugins/{plugin_id}`, in the Claude Enterprise Plugins API. The request sets the pin, which holds the plugin on one version, through the API. From then on, saves in claude.ai leave the served version alone until someone chooses a version in claude.ai or a publish into the plugin goes through. In either case the plugin stays pinned.

The request also cancels any wait. The build that was waiting for its scan is not lost: it stays stored, but it is served only if someone chooses it. The developer can do so by passing its ID as `served_version_id`, provided that members can be served that version.